**Was a cost reported before an Agent SDK exception?**

Reaching the `except` block in Python, or `catch` in TypeScript, doesn't always mean that the cost went unseen. If the failure was an error result, the loop received that message, including its estimated `total_cost_usd`, before the exception. If a connection or process failed, no result message came from that failure. This ordering applies to a single-shot `query()` call in the Claude Agent SDK.

```python
try:
    async for message in query(prompt="Summarize this project"):
        if isinstance(message, ResultMessage):
            print(f"Running total: ${message.total_cost_usd or 0}")
except Exception as error:
    print(f"Session ended with an error: {error}")
```